**Chatty question:** So we got a bit enthusiastic with self-hosted Claude Managed Agents 0.20.0: async tools in a few sessions, plus a couple of scheduled deployments. Now we're heading back to the older release. Do I have to tear all of that out?

**Answer:** Only the async tool sessions need work. While 0.20.0 is still up, let each session that uses async tools finish, and then archive it, because its turns can fail on the old release. Your scheduled deployments can stay exactly as they are. They won't run on the old release, though, and stay dormant until you upgrade again, so don't count on their work during that period.